`manage-tags` is the skill in the Claude marketplace's Timebase Historian plugin that creates datasets and adds or edits tags in the Timebase Historian, a time series historian for industrial data. Its listing gives examples of the work: creating a new dataset with its retention, adding new tags with their data type, description and units, or making changes to the details of a tag that already exists.